Amara leads a small engineering group at a publishing house. Her container image, database and secrets are ready, and she wants to launch the service her Claude Code users sign in through, closed to outside traffic and without operating a cluster.

The Google Cloud worked example deploys Claude apps gateway to Cloud Run with internal-only ingress:

```bash
gcloud run deploy claude-gateway \
  --image="${REGION}-docker.pkg.dev/${PROJECT_ID}/claude-gateway/gateway:<version>" \
  --region="$REGION" \
  --service-account="claude-gateway@${PROJECT_ID}.iam.gserviceaccount.com" \
  --min-instances=1 \
  --max-instances=8 \
  --timeout=3600 \
  --ingress=internal \
  --network="$VPC" --subnet=cc-gateway-subnet --vpc-egress=private-ranges-only \
  --set-secrets=/etc/claude/gateway.yaml=gateway-config:latest,GATEWAY_JWT_SECRET=gateway-jwt-secret:latest,OIDC_CLIENT_SECRET=gateway-oidc-client-secret:latest,GATEWAY_POSTGRES_URL=gateway-postgres-url:latest \
  --no-invoker-iam-check
```

`--set-secrets` mounts the config at `/etc/claude/gateway.yaml` and injects the other three secrets as environment variables. `--no-invoker-iam-check` lets requests reach the gateway's own sign-in, and the network flags connect it to the Cloud SQL private IP. Amara should adapt the command to her environment, since it is a working example for customer-managed infrastructure rather than a supported production deployment.